Arm 1, the baseline of the three-arm protocol for Claude API preserved-thinking migrations, reuses the eval's existing score under one condition. The score counts as a clean baseline only if the runs behind it received no 400 errors from the preserved-thinking check. That check applies on models such as Claude Fable 5.1: the API recomputes the conversation record from the request and requires it to match the record in each replayed `thinking` block's `signature`.